Error handling in a CAD drawing assistant's admin tool treats every failure alike: wait and resend. That loop never ends for one customer-flagging call and succeeds on the second try for another.

The statuses differ. When a user profile update marks an end customer as eligible for zero data retention (ZDR), using the `platform-efs-attestation-2026-11-05` beta, a `503` means Anthropic couldn't check the organization's access. Trying again is the right response.

A `403` has two possible causes, and each needs a fix. The credential might lack the role it needs, which is developer or higher. Otherwise, the organization can't mark end customers. In that case, the developer checks that the company accepted the Platform Zero Data Retention terms and that the credential belongs to the organization that serves the end customers. Access can take a few minutes, and the account team can help if the error continues.